**Stopping pull requests to repositories with a given name prefix**

Suppose Claude Code is connected to an MCP server configured under the name `github`, and you want no pull request created through it for any repository whose name begins with `acme-private`. The tool that does this work is `create_pull_request`, and the repository arrives in its `repo` parameter. On Claude Code v2.1.352 or later, one deny entry in a settings file refuses those calls: `mcp__github__create_pull_request(repo:acme-private*)`.

```json
{"permissions": {"deny": ["mcp__github__create_pull_request(repo:acme-private*)"]}}
```